**Posting review findings to a GitLab merge request**

GitLab merge requests used to be rejected as an unsupported target when Claude Code was asked to post code review findings as comments. Version 2.1.257 removed that limitation, and the findings are now posted with this command:

```bash
glab mr note
```

The Claude Code slash command that gained this ability is `/code-review`, run with its `--comment` option.